A small trading club run by Tomasz, a warehouse manager, meets monthly to discuss rule-based trading of crypto perpetual futures on Hyperliquid. Tomasz wants to prepare two variants of an idea, test both on past data, record his reasoning and send the outcome to the members.

The Keel plugin for Claude covers each step. Its Claude marketplace listing names five things a user can do:

- Build and edit strategies by describing them
- Backtest them and compare runs side by side
- Start from a verified strategy in the Keel library
- Keep notes on strategies and share a result by link
- See how the strategies run in Keel are doing

Tomasz could start from a verified library strategy, describe an edit to Claude, backtest both versions against Hyperliquid history and compare the runs. He then keeps notes and shares a result by link. Keel gives no investment advice or recommendations.